# Questions and Answers: The Common Room Call-Types Guide

**What is the guide?**
It is a reference file of the call-prep skill in the Common Room plugin, a partner-built plugin in Anthropic's knowledge-work-plugins GitHub repository. Six call types each get a goal and prep steps: Discovery, Demo, Expansion, Renewal/Retention, QBR (Quarterly Business Review) and Save/Risk.

**How many features should a Demo highlight?**
The guide says 1-2, chosen from the prospect's known activity, because a Demo should show the product in the context of specific needs. Prep also notes features already explored and competitors in the stack, and matches depth to a technical evaluator or an economic buyer.

**What opens an Expansion conversation?**
Usage data demonstrating value already delivered comes first. The goal is to identify and close an upsell, cross-sell or seat expansion, so prep looks for the product areas with the highest recent adoption and for emerging teams or use cases. Expansion is framed as a natural next step tied to business outcomes.

**Does a QBR lead with feature usage?**
No. A QBR leads with business outcomes and surfaces 1-2 surprising stats. It aims to review progress, align on strategy and deepen the executive relationship, drawing on 90-day signal trends and breadth of adoption across teams. A forward-looking agenda and next-quarter goals come along too.

**When do solutions come up on a Save/Risk call?**
They come after questions. The call seeks to understand and reverse a negative trajectory, so the rep identifies what dropped and when, checks for unresolved tickets, and acknowledges the decline signals without defensiveness. A concrete action plan should be ready.